# Troubleshooting calls to the Usage and Cost Analytics API

These entries cover the beta Usage and Cost Analytics API, which reports an organization's historical token usage and cost.

**I set an access token, but the SDK still uses my API key.**
The SDK and the `ant` CLI prefer the key when `ANTHROPIC_API_KEY` and `ANTHROPIC_AUTH_TOKEN` are both set. Keep `ANTHROPIC_AUTH_TOKEN` and unset `ANTHROPIC_API_KEY`.

**I have a token and want to make a plain HTTP request.**
Put the token in an `authorization: Bearer` header, which takes the place of `x-api-key`.

**I replaced the SDK with my own HTTP client. What must I now send myself?**
Every request needs `anthropic-beta: analytics-usage-cost-2026-08-24` and an `anthropic-version` header. The SDK and the `ant` CLI supply these two automatically, so they are easy to miss in hand-written requests.

**I passed `limit=10` and received more than ten rows.**
This is expected with the SDK and the `ant` CLI. They fetch the remaining pages while you read the results, and `limit` controls how many rows each page holds. It doesn't cap the total.

**I can't create an Admin API key in the Claude Console.**
An individual Console account isn't able to create one. Either use your company's Claude Console organization, if it has one, or set up an organization on the Organization settings page (`platform.claude.com/settings/organization`). Organizations on the claude.ai Team plan don't have access to the Admin API.

**Which key do I send on a cloud platform?**
On Claude Platform on AWS and on Claude Models on Google Cloud (Anthropic managed), authenticate with the platform's own credentials. An Admin API key or `read:analytics` key isn't what these requests use.